Samuel is on call for an online ticketing service. One noisy error fires thousands of times for a single user, while a quieter one blocks hundreds of customers, and he wants to know how an automated review would order them.

The agent in the Sentry triage quickstart for Claude Managed Agents ranks issues by users affected, which puts the quieter error ahead in Samuel's case. A run begins by searching the selected Sentry project for unresolved issues seen in the last 24 hours. For the highest-impact candidates, it pulls representative events, stack traces, and release and trace context. It then classifies each issue as new, regression, escalating or ongoing, and ranks them by users affected. The findings go into a one-page file, `TRIAGE_REPORT.md`.